**Finding the uv executable for a Claude for Desktop config**

Running `which uv` on macOS or Linux, or `where.exe uv` on Windows, prints where the `uv` program is installed. That output matters when registering a Python Model Context Protocol (MCP) server with Claude for Desktop, because the app may need the complete path rather than the bare name. The place to put it is the server's `command` field in `claude_desktop_config.json`, replacing the value shown here:

```json
"command": "uv"
```